Claude Sonnet 5.6 calibrates its effort levels differently from Claude Sonnet 5.5, so a level chosen for the older model needs a new test after migration. Effort is the parameter that controls how many tokens Claude spends on a response. The default changed too: Claude Sonnet 5.6 uses `medium`, one level below the `high` default of earlier Sonnet models that support effort. This Python Messages API call sets the level explicitly:

```python
client = anthropic.Anthropic()

response = client.messages.create(
    model="claude-sonnet-5-6",
    max_tokens=4096,
    messages=[{"role": "user", "content": "Review this migration plan for gaps"}],
    output_config={"effort": "medium"},
)
```